**Which group settings can still be locked in Claude for Government**

Only **Allowed connectors**, **Approved plugin sources**, and **Blocked plugin sources** kept a way to be locked among an organization's group settings after Claude for Government release 2026.11.19.1. On other group settings, a lock saved before the release stayed in place along with its value, and taking that lock off remained possible. An administrator looking for the missing control on the **Config** page is seeing that release's removal of the lock option.